**Q: One agent to create from scratch, one existing agent to review for security. Any `/claude-api` shortcuts for Managed Agents?**

There is one for each job. For the new agent, run the onboarding flow, an interview-driven walkthrough for setting up a Managed Agent:

```text
/claude-api managed-agents-onboard
```

For the existing one, run the security check:

```text
/claude-api managed-agents-secure
```

The second command compares the agent's settings with the "Secure your Managed Agents deployment" guide. It is read-only, so your settings stay as they are, and it is available through the `claude-api` skill bundled with Claude Code. Both subcommands target Claude Managed Agents, Anthropic's hosted surface for server-managed stateful agents, which is in beta.